**Unsolicited tasks in SEP-2663**

Unsolicited tasks, in the Model Context Protocol proposal SEP-2663 (created 2026-04-27), are tasks that a server returns for ordinary requests carrying no `task` flag. They eliminate the per-request opt-in and the `tools/list` warmup of the experimental `2025-11-25` design. The extension capability is the single handshake point, declared by the client in its per-request capabilities:

```jsonc
{
  // Other request parameters...
  "params": {
    "_meta": {
      "io.modelcontextprotocol/clientCapabilities": {
        "extensions": {
          "io.modelcontextprotocol/tasks": {},
        },
      },
    },
  },
}
```

The current MCP specification governs changes made after finalization.